**How Zoom's granular scopes are named: summaries and templates**

The partner-built Zoom plugin in the GitHub repository anthropics/knowledge-work-plugins is a Claude plugin for planning, building and debugging Zoom integrations. It includes a reference file, `skills/oauth/references/granular-scopes.md`, that pairs Zoom Meeting API endpoints with their granular OAuth scopes. A granular scope is a colon-separated string in the pattern `product:action:resource`, and variants of it end in `:admin` or `:master`.

The endpoint "Get a meeting or webinar summary" shows the full pattern. The product is `meeting`, the action is `read` and the resource is `summary`, which gives three listed forms:

```
meeting:read:summary
meeting:read:summary:admin
meeting:read:summary:master
```

Changing the action gives the scopes for "Delete a meeting or webinar summary": `meeting:delete:summary`, `meeting:delete:summary:admin` and `meeting:delete:summary:master`.

The third summary endpoint has fewer forms. For "List an account's meeting or webinar summaries", the plugin's reference gives only `meeting:read:list_summaries:admin` and `meeting:read:list_summaries:master`. No unsuffixed form of that scope appears in the table.

Meeting templates use the same `meeting` product prefix, and both template endpoints have all three forms. "List meeting templates" is paired with `meeting:read:list_templates`, `meeting:read:list_templates:admin` and `meeting:read:list_templates:master`. "Create a meeting template from an existing meeting" is paired with `meeting:write:template`, `meeting:write:template:admin` and `meeting:write:template:master`.

In both groups the list endpoint keeps the action `read` and marks the resource with a `list_` prefix and a plural noun, as in `list_summaries` and `list_templates`.